Drafting a Markdown summary in the sandbox, looking it over and then changing a paragraph are all file operations that Claude can carry out server-side through the Claude API. The developer enables them by declaring the code execution tool and nothing else:

```json
{
  "type": "code_execution_20260120",
  "name": "code_execution"
}
```

That declaration automatically gives Claude a capability for creating, viewing and editing files in the container, and its name is `text_editor_code_execution`.